**A friend told me Android-MCP isn't tied to Claude, even though it shows up in the Claude marketplace. Is she right that I can use a different model with it?**

She is right, going by the listing's own claim. Android-MCP, the open-source MCP server that connects AI agents to Android devices, lists a key feature called "Bring Your Own LLM/VLM", and the description under it reads: "Works with any language model." So although the marketplace page offers an "Add to Claude" option, the server is presented as independent of one particular model. The listing states this in general terms and does not name specific models there.